"The Complete Guide to Building Skills for Claude" is an Anthropic guide, and its chapter "Distribution and sharing" makes an argument aimed at builders of MCP integrations. The chapter holds that skills make an MCP integration more complete. Its reasoning is that users compare connectors before choosing one, and a connector that comes with skills offers a faster path to value, which gives it an edge over alternatives that provide only MCP.